A crossword-making tool is a single web page with no server behind it. Its author wants a button that asks Claude for clue ideas, so he bundles the Claude library and his API key into the page's script and expects it to behave as it did in his terminal.

The Anthropic TypeScript SDK (`@anthropic-ai/sdk`) does not run in web browsers out of the box. Browser support is disabled by default, and the reason is the very thing he just did: running the SDK in a browser could expose API credentials.

He can keep the default in place by moving the Claude call to a runtime that the SDK supports, such as Node.js 20 LTS or later (non-EOL), Cloudflare Workers or Vercel Edge Runtime. The key stays in that runtime's environment, and the crossword page requests its clues from there.